**Q: I expected the ceiling on Claude fast mode to show up as one combined token number. The response headers seem to have two "limit" values. What do they mean?**

The maximums are reported per direction rather than as a single total. Responses include two headers for the fast mode ceiling, and each is a count of tokens per minute:

- `anthropic-fast-input-tokens-limit` is the maximum number of fast mode input tokens per minute.
- `anthropic-fast-output-tokens-limit` is the maximum number of fast mode output tokens per minute.

Both describe the dedicated rate limit for fast mode, the `speed: "fast"` option on supported models such as Claude Opus 5.5, which is separate from your standard rate limits. Staying below both values doesn't rule out a `429`, since fast mode's ramp limits can trigger one after a sharp rise in usage.